A lawyer at a logistics company already described her employer while setting up another legal tool from the same collection, and she would rather not repeat it.

The `cold-start-interview` skill in the `regulatory-legal` plugin (anthropics/claude-for-legal) looks for a shared company profile at `~/.claude/plugins/config/claude-for-legal/company-profile.md`. When the file exists, Claude reads it and shows a one-line confirmation of her name, practice setting, company, industry and jurisdictions. She can say "update" to change the profile. Once she confirms, Claude skips the company questions and goes straight to the plugin-specific ones.

When the file does not exist, Claude asks the company questions, writes the answers to the profile using the template `references/company-profile-template.md` in the plugin root, and tells the user: "I've saved your company profile — the other legal plugins will read it and skip these questions."